A small self-hosted analytics server handles Claude account logins without an authentication framework. Nothing in its stack picks the right key for checking a token, so the developer has to write that part.

Sign in with Claude (a Beta Service) supports verifying an ID token's signature yourself. The token's header names the algorithm (`alg`) and the key (`kid`) that signed it. The server proceeds as follows:

1. Fetch the keys from the `jwks_uri` in the discovery document.
2. Reject the token unless `alg` equals **ID token signing algorithm** on the app's **Settings** tab in the Claude Console. During an algorithm switch, accept ES256 and RS256.
3. Select the key whose `kid` and `alg` match the header.
4. If none matches, fetch the keys again, and reject the token if there is still no match.
5. Verify the signature with that key, using a cryptography library.

After the signature passes, the server checks the token's claims.